`outcome` on the `mcp_server_managed_auth_issuer_registered` activity of the Claude Compliance API (GET `/v1/compliance/activities`) tells how an administrator's request ended when an MCP server's authorization server was asked to trust an identity issuer. "success" means the authorization server accepted the issuer. "refused" means it answered with a refusal. "unconfirmed" means no clear answer came back, so the issuer may or may not be trusted; to find out, ask the connected service behind the MCP server. The schema also lists "unspecified", but that value is never emitted.